**Q: What does the backend call for a Zoom chatbot token look like, and what do I do with the result?**

The backend POSTs `grant_type=client_credentials` to `https://zoom.us/oauth/token` as form-urlencoded content, with an `Authorization: Basic` header of base64-encoded `CLIENT_ID:CLIENT_SECRET`. The Zoom plugin's example for this Client Authorization (Chatbot) flow is:

```javascript
const response = await axios.post(
  'https://zoom.us/oauth/token',
  qs.stringify({
    grant_type: 'client_credentials'
  }),
  {
    headers: {
      'Authorization': `Basic ${Buffer.from(
        `${process.env.ZOOM_CLIENT_ID}:${process.env.ZOOM_CLIENT_SECRET}`
      ).toString('base64')}`,
      'Content-Type': 'application/x-www-form-urlencoded'
    }
  }
);
```

Zoom's response contains `access_token`, `expires_in`, `scope` and `token_type`. Send the `access_token` as a Bearer token on Chatbot API requests.